**Removing a marketplace takes its plugins with it**

Dropping a plugin marketplace from Claude Code has effects beyond the marketplace itself. Its plugins are uninstalled, and the data, options and secrets belonging to those plugins are deleted wherever Claude Code is able to delete them. Take that into account before clearing out a marketplace, for example one with a refused name. The command with these effects is `claude plugin marketplace remove <name>`.